An inclusion proof, returned by `GET /v1/compliance/transparency_log/inclusion?leaf_index={index}` in the Compliance API, lets you verify that an Access Transparency event is committed in the transparency log (beta). For an index read off a served event, a `404` is transient: a checkpoint (the log's signed commitment to its entries) covering it is published shortly, so retry after a short delay. Escalate when the event has a `transparency_log_leaf_index` and the proof is still unavailable long after that covering checkpoint should have been published.